**What sequence should I put in a runbook for repairing a wrong stored domain or ID on a Claude Enterprise MCP tunnel?**

Use three stages, and keep them in this order:

1. Edit every wrong value, using what an Owner reads from the correct tunnel's page in claude.ai. Deploy nothing yet.
2. Get credentials for the correct tunnel where the install needs them, meaning a connect token and trust for your certificate authority (CA). A domain-only mistake skips this stage.
3. Deploy the corrected value.

Argo CD installs turn off automated sync before stage 1, since sync would push the edit out immediately. Add one precondition to the runbook: a research preview tunnel can follow this procedure only on release 3.0.0 or later.